**Copy on select in Claude Code**

Copy on select, a toggle in `/config`, controls whether text selected in Claude Code's fullscreen rendering (research preview) goes to the clipboard automatically when the mouse is released. With it off, `Ctrl+Shift+c` copies manually, and `Cmd+c` also works on terminals that support the kitty keyboard protocol, such as kitty, WezTerm, Ghostty, and iTerm2. Whenever a selection is active, `Ctrl+c` copies it instead of cancelling.